A null display name in the response to enabling a federation rule for a workspace is documented behavior in the Anthropic Terraform provider (public beta). The workspace's display name is filled in when listing, and it comes back null in the enable response. The read-only String attribute with this behavior is `workspace_name`, on the `anthropic_federation_rule_workspace` resource.